Claude Haiku 4.5, Haiku 5.5, Sonnet 4.6, Sonnet 5, Sonnet 5.5, Opus 4.5, Opus 4.6, Opus 4.7, Opus 4.8 and Opus 5 can all run on the Messages API with up-front thinking turned off via `thinking.type`. Haiku 5.5, Sonnet 5.5 and Opus 5 need effort at `high` or below. This full list holds on six platforms: Microsoft Foundry (hosted on Anthropic), Claude Models on Google Cloud (Google managed), Claude Models on Google Cloud (Anthropic managed), Claude Platform on AWS, Amazon Bedrock (bedrock-runtime) and the Claude API.